`sessionRetentionHold` (Suspend session deletion) should be removed second, not first, when an admin of Claude Desktop on a third-party cloud moves off the setting before it stops working on December 17, 2026. Anthropic's changelog entry of November 3, 2026 gives a fixed order. Step one sets `chatSessionRetentionDays`, `coworkSessionRetentionDays`, and `codeSessionRetentionDays` to 3,650 days. Step two, taken once devices have the new periods, removes `sessionRetentionHold`.